**Q: I'm fairly new to Git. Someone told me to use "worktrees" if I want several Claude Code sessions going at once. What are they, and is there much setup?**

Git worktrees are an extension of Git's branching functionality. They let you create complete copies of your project in separate directories on your machine. That's exactly what parallel Claude Code work needs: each instance gets its own copy to edit, so the instances don't modify the same files at the same time and produce conflicting code.

The one condition is that Git manages your project. If it already does, you can start using worktrees immediately. Create a worktree per task, run a separate Claude Code instance in each, and merge the results when they're done.